Node cannot find the script. A contractor evaluating a Claude-powered tenant FAQ for an apartment building copied the claude-api skill's report command and left the placeholder untouched:

```bash
R="<base directory>/shared/evals/report"
B="$R/build-report.mjs"; [ -f "$B" ] || B="$R/build-report-lite.mjs"
node "$B" .claude/hillclimb/<flow>/
```

He then tried his own project's root folder in its place, with the same result.

The eval report builders ship with the skill, so their path starts at the skill's location. `<base directory>` stands for the value labelled "Base directory for this skill", which is displayed when the claude-api skill loads. He copies that value into the first line, so that `R` points at the skill's `shared/evals/report` folder. The other placeholder, `<flow>`, is the name of his eval's directory under `.claude/hillclimb/`. With both filled in, the command runs the full builder if it exists and the lite builder otherwise.